**"Output blocked by content filtering policy" error**

"Output blocked by content filtering policy" is the text of an error message that Anthropic's commercial customers can receive. The reason it occurs is the subject of the Anthropic Privacy Center article "Why am I receiving an 'Output blocked by content filtering policy' error?" That article is part of the Commercial Customers collection at privacy.claude.com, which covers the API, the Console, and the Team and Enterprise plans.